`/ip-legal:clearance`, the first-pass trademark triage in the ip-legal plugin of Anthropic's claude-for-legal repository, instructs Claude to close its output with a next-steps decision tree, following `## Outputs` in the plugin's CLAUDE.md. The tree has five default branches: draft the X, escalate, get more facts, watch and wait, and something else. These are a starting point and not a lock-in, so Claude is told to customize the options to what the triage just produced. In the skill's words, "The tree is the output; the lawyer picks."